Adaptive thinking, in which the model determines when and how much to think, is always on for both Claude Opus 5.5 and Claude Fable 5.2. The two models also agree on forced tool choice, which returns a 400 error on each, and they use the same Messages API and tool use patterns. The parts of a request that deal with thinking and tool choice therefore carry over in a migration to Claude Fable 5.2.